**Q: Claude Fable 5.2 for agentic coding: is `low` effort usable, or do I need the default?**

`low` held up well in Anthropic's measurement. Working alone on Anthropic's internal agentic-coding benchmark, which has 370 repository tasks graded by their own tests, Claude Fable 5.2 at `low` effort scored 88.9% and cost $1.05 USD per attempt. At `high`, the model's default effort on the Messages API, the score rose to 93.5% and the cost to $5.39 USD per attempt. That is 4.6 more points for roughly five times the cost. Both results come from one attempt per task, so each is a single pass over the task set.